A reminder that every cell is a lead closes out a claim-charting run in Anthropic's litigation-legal plugin. It arrives in a summary readout that also reports the gap list, element counts by state, file paths, jurisdiction, phase, claim(s) and target(s). The files behind those paths are a markdown chart, a CSV of values with a `_sources` companion, and an Excel or Sheets version as the user prefers, each bearing the work-product header. This is the output specified for the `/claim-chart` skill.